A product designer is sketching an internal analysis tool and worries about vague requests. If a colleague types something ambiguous, should the tool guess and run, or stop and check? He looks for an example of how another company handled it.

Bridgewater Associates offers one. The asset management firm was building an Investment Analyst Assistant with Claude on Amazon Bedrock, a tool that takes basic instructions, generates Python code and outputs charts and tables. In Anthropic's announcement of September 28, 2023, Aaron Linsky, Bridgewater's CTO - AI/ML, said: "When the Investment Analyst Assistant isn't certain about the path to take, it will also ask clarifying questions before attempting to execute." Two details matter for the designer. The questions arise when the assistant is uncertain, and they come before any attempt at execution. This is Linsky's account of a tool he then called upcoming.